The `single-agent-loop` skill, in Anthropic's single-agent-loop-kit repository on GitHub, defines when an eval result is unclear. Its comparison script, `compare.py`, can report that a change scores worse and, in the same output, that the task changed in a single rep (one repeated run of that task) and may be noise. If the task is off the path the change touched and its trace shows no cause, the skill tells Claude not to recommend keep, fix or revert. Claude recommends more reps instead, proposed at the check-in with the person as a paid run with its size and estimate.